# Validation in a Zoom Chatbot: utils/validation.js

The Node.js chatbot project in the Zoom plugin's setup guide (the Zoom plugin is a partner-built Claude plugin in anthropics/knowledge-work-plugins) consists of server.js, routes/webhook.js and three utility files: utils/auth.js, utils/chatbot.js and utils/validation.js. The last of these exports three functions.

## Webhook signatures

A webhook is a request that delivers an event to the bot. `verifyZoomWebhookSignature` reads two headers, `x-zm-signature` and `x-zm-request-timestamp`, and throws "Missing signature headers" if either is absent. It then recomputes the expected signature as an HMAC-SHA256 hex digest, keyed with the webhook secret token:

```javascript
const message = `v0:${timestamp}:${JSON.stringify(req.body)}`;
const hash = crypto
  .createHmac('sha256', process.env.ZOOM_VERIFICATION_TOKEN)
  .update(message)
  .digest('hex');

if (signature !== `v0=${hash}`) {
  throw new Error('Invalid webhook signature');
}
```

The signed string begins with `v0:`, while the header value begins with `v0=`.

## Message text

`sanitizeMessage` applies a limit of 4096 characters. Anything other than a string becomes an empty string. A string is trimmed, stripped of control characters and truncated, in that order:

```javascript
if (typeof message !== 'string') return '';
return message
  .trim()
  .replace(/[\x00-\x1F\x7F]/g, '')
  .substring(0, 4096);
```

## JIDs

A JID is an address-style identifier such as `v1abc123xyz@xmpp.zoom.us`. `isValidJID` returns false for non-strings and blank strings, and otherwise tests the value against `/^[^@\s]+@[^@\s]+$/`. The pattern demands two parts, neither containing whitespace, joined by exactly one @ sign.